What matters for placing a project ID is the Amazon Bedrock API that a client calls underneath. For Enterprise Frontier Safeguards (EFS) requests to Claude, the Anthropic SDK's `bedrock-runtime` client goes through `InvokeModel`, so filling in the SDK's workspace ID argument leaves the end customer's project unnamed. `InvokeModel`, streaming or not, reads `user_profile_id` from the body and the project ID from a header. That header is `X-Amzn-Bedrock-ProjectIdentifier`, which Python code passes to `client.messages.create` like this:

```python
extra_headers={"X-Amzn-Bedrock-ProjectIdentifier": "proj_abc123def456"},
```